Any task in Claude that reads or changes properties, contacts, agenda, tasks, documents or messages in the Omnicasa real estate CRM is meant to follow a set of house rules. Those rules concern how to work in the CRM with the omnicasa tools. The Omnicasa plugin for Claude keeps them in a skill called `omnicasa-basics`.